Imagine that the Claude API has started replaying a turn's unfinished block, and the request is then refused. The developer pays for that request's input and for whatever new output was produced. It is priced at the rates for a refusal partway through the response, no matter which refusal category is involved. The rule applies to resuming requests in Resumable Messages, a feature that is in beta.